**We opened a ticket about crashes on our Claude Desktop 3P fleet. How would Anthropic support even know which crash reports are ours?**

Support finds them through the organization ID. Claude Desktop on third-party (3P) tags its essential telemetry (crash reports, error stack traces, and performance timings) with an organization ID. As an administrator, set the `deploymentOrganizationUuid` key so that Anthropic support can find the issues you report. This helps only while the reports are being sent. With `disableEssentialTelemetry` set to `true`, Anthropic receives no crash or error reports from your fleet, and your team has to collect application logs from the affected machines and send them to Anthropic directly.